A hobbyist building a knitting-pattern explainer in Python wants proof, on her own laptop, that her Claude requests leave trace records. She has no monitoring service to send them to.

The Anthropic SDK emits OpenTelemetry spans (one record per request) through the tracer provider her program registers, so a provider that prints to the console is enough. After `pip install --upgrade anthropic` and `pip install opentelemetry-sdk`, she writes:

```python
from anthropic import Anthropic
from opentelemetry import trace
from opentelemetry.sdk.trace import TracerProvider
from opentelemetry.sdk.trace.export import ConsoleSpanExporter, SimpleSpanProcessor

provider = TracerProvider()
provider.add_span_processor(SimpleSpanProcessor(ConsoleSpanExporter()))
trace.set_tracer_provider(provider)

client = Anthropic()
```

`TracerProvider` comes from `opentelemetry.sdk.trace`, while the exporter and the processor both live in `opentelemetry.sdk.trace.export`. Registration through `trace.set_tracer_provider(provider)` comes before any call she wants to see, and `Anthropic()` needs no tracing argument.